Switching a large volume of Claude API traffic from one model to another all at once can produce 429 errors, even while usage stays under the input and output tokens per minute limits. The model receiving the traffic sees a sharp rise in usage, and the API restricts that growth separately for each model. Shift the load gradually instead. The mechanism responsible is the ramp limit.